The default region in a surf-forecast startup's AWS templates is `us-west-1`, and a developer is about to create a bucket there for the safety data of the Claude chat feature, planning to move it if needed.

That plan fails twice. For Enterprise Frontier Safeguards (EFS, in beta) customer-owned storage, the bucket and its KMS key must be in one of seven regions: `us-east-1` (recommended), `us-east-2`, `us-west-2`, `eu-central-1`, `eu-west-1`, `ap-northeast-1`, or `ap-southeast-2`. His default isn't among them. A bucket's region also can't be changed later, so he has to decide before creating it.

The choice has a limited effect. It sets where AWS stores the bucket's objects. Where model inference runs, and where Anthropic processes the data, stay the same whichever region he picks.